**When to use a Claude Code hook instead of a skill**

Hooks are Claude Code's event-driven customization option, and they are the right choice over skills for three jobs. One is an operation that should run on every file save, such as running a linter each time Claude saves a file. Another is validation before specific tool calls. The third is automated side effects of Claude's actions. Skills activate on what the user asks rather than on events.